In the Amazon S3 Terraform setup file for Enterprise Frontier Safeguards (EFS) on Claude Platform, the bucket resource `aws_s3_bucket.retention` carries a region precondition:

```hcl
condition = local.provider_region == var.region
```

When the AWS provider is set to one region and the `region` variable names another, the apply stops and nothing is changed. The remedy is to give `AWS_REGION` and `region` the same value: the region applied in before, or, for a first apply, the region in the Claude Console's command. With no command from the Console, use us-east-1, which Anthropic recommends.